The support staff at a logistics firm run tasks in the Claude tab of Claude Desktop on 3P. They noticed that engineers in Code sessions have a mode with automatic safety review, and they asked their administrator why they can't select it.

That mode is Auto mode, in which a safety classifier reviews Claude's actions and blocks the ones it judges risky. It needs a model that supports it. The `autoModeEnabled` key controls where it appears:

- **Not set**: Code sessions offer Auto mode. New sessions start in it unless the user has already chosen another mode or a Claude Code `permissions.defaultMode` applies.
- **`true`**: the mode is also offered in tasks in the Claude tab.
- **`false`**: Auto mode is removed from both tabs.

The administrator sets `autoModeEnabled` to `true` so that the support staff's tasks offer it too.